**Our gateway adds beta names as an HTTP header on every Claude call. Will that carry over when we point it at Bedrock's `bedrock-runtime` endpoint?**

Not for InvokeModel, the Amazon Bedrock API that the Anthropic SDK and the `ant` CLI call on that endpoint. It doesn't read betas from a header. It looks for an array named `anthropic_beta` in the request body, for example `"anthropic_beta": ["compact-2026-09-04"]`.

With the Anthropic Python SDK, you pass `betas` to `client.beta.messages.create`, and the SDK writes the names into the body for you:

```python
from anthropic import AnthropicBedrock

client = AnthropicBedrock(aws_region="us-west-2")
response = client.beta.messages.create(
    model="global.anthropic.claude-opus-4-6-v1",
    max_tokens=16000,
    betas=["compact-2026-09-04"],
    messages=[
        {"role": "user", "content": "Name three chess openings."},
        {"role": "assistant", "content": "Ruy Lopez, Sicilian, and French."},
        {"role": "user", "content": "Which one suits beginners?"},
    ],
    compaction={"type": "summarize"},
)
```

Install the SDK with `pip install -U "anthropic[bedrock]<2"`, the last major version before API version `2026-10-21`.